On a bot's dependency update, the new dependency's code can execute before Claude's PR Steward has begun working. This can happen when the environment's setup script installs the repository's dependencies, since that script can run on the pull request's branch ahead of Claude Code's launch. To reduce what such code can reach, give PR Steward only the environment and credentials required for building and testing your code, and do so before the bot is listed.